A finance director at a large retailer has AI agents doing data entry and little else. A colleague proposes more ambitious projects for 2026, and he asks whether that would put the company ahead of its peers or merely level with them.

According to the 2026 State of AI Agents Report, it would put the company with the majority. The report found that 81% of organizations planned to move beyond simple task automation toward more complex AI projects in 2026, with enterprises leading at 87%. It illustrates "more complex" with two plans: 39% expected to develop agents that handle multi-step processes, and 29% planned to deploy agents for cross-functional projects spanning multiple teams or departments. These figures record stated plans for the coming year, not completed deployments.